**Worked example: a child's iPhone goes missing under Tinyphone**

A parent manages a child's iPhone with Tinyphone, a plugin in the Claude marketplace, and the child comes home without the phone. Finding a lost phone is one of the things that the plugin lets a user ask Claude to do, alongside seeing or changing any phone's mode, apps, websites and Apple settings.

The plugin's skill for this case is tinyphone-lost-phone. It applies to a lost or stolen iPhone that Tinyphone manages, and it is meant for situations such as a phone being lost, left somewhere or stolen. It covers five actions:

1. Locking the phone with a message.
2. Making it ring.
3. Seeing where it is.
4. Unlocking it when it is found.
5. Erasing it.

Suppose the parent asks to turn on Lost Mode, or later decides to erase the phone. The Tinyphone listing says that Claude asks the user before either step. The listing gives the same assurance for deleting, restarting or updating a phone, removing a passcode and inviting someone.

Suppose the parent then asks Tinyphone to read the child's messages for clues. That request belongs to a different skill, tinyphone-cannot-do, which sets out what Tinyphone cannot do "so an assistant says so instead of pretending." It is used when a person asks Tinyphone to read messages, photos or where someone is, or to set up a phone from the chat.